A production scheduler spots two different delivery dates in the same customer request and wonders which one the price will assume. The intake form contract of the claude-for-manufacturing plugin records such contradictions in `ambiguous_register`. Its worked example holds this case:

```yaml
    values_found:
      - { value: "2026-11-03", source_ref: "EA-RFQ-2291.pdf:p1" }
      - { value: "week of Nov 10", source_ref: "EA-RFQ-2291.pdf:p2" }
```

When the register has an entry on a field the quote depends on, the `quote-build` skill quotes against one value, names which one it used, and states the other explicitly. The scheduler would see both dates on the quote.

An incomplete quantity list degrades in a similar way. If `quantities` has only one entry although quantity breaks were requested, `quote-build` quotes what is there and states that breaks were not captured.